`spend_limits_admin_api_writes_not_enabled` is an error code that the Claude API's beta Get Spend Limit endpoint can return, and it comes with HTTP status 403. The endpoint, `GET /v1/organizations/spend_limits/{spend_limit_id}`, retrieves a spend limit by ID. This code is not the only possible failure, because the endpoint can also return the Claude API's general HTTP errors, as any method can.